**How a connector block is addressed without an ID**

Code that stores the result of blocking a directory connector will find no separate block ID in the response. The block is identified through the connector that it covers, using `directory_connector.id`. What the record does is keep members of the organization from asking for that single connector. In the Claude API's beta Connectors API, open to Claude Enterprise organizations, this record is the Connector Request Block, whose object type is named `BetaConnectorRequestBlock`.